The single Enterprise seat is the current billing model for Claude Enterprise, and it applies to all new Enterprise plans. It replaces two legacy arrangements: Chat-only seats and Standard/Premium seats can no longer be bought in new contracts. Organizations on either legacy plan type transition to the single Enterprise seat at their next renewal.